`mcp-client-2026-11-21`, `mcp-client-2026-09-15` and `mcp-client-2025-11-20` are the beta headers that enable the MCP connector in the Messages API on the Claude API and on Claude Models on Google Cloud (Anthropic managed). The connector links Claude to remote Model Context Protocol (MCP) servers, and a beta header is required to use it. On these two platforms, any one of the three values is accepted.